Junk offers pour into the booking address of Farid's guesthouse. He wants them put away and tagged so that he can find them later, and he doesn't want an alert for any of them. The `smart_classifier` example listener in the email-agent demo of Anthropic's claude-agent-sdk-demos repository handles this case first. It is a TypeScript script that runs when an email arrives and asks Claude for a structured classification through `context.callAgent`. When the returned `category` is `"spam"`, the handler archives the message with `context.archiveEmail`, tags it with `context.addLabel` and the label `"spam"`, and returns. The early return means that no notification is sent and the later starring and labeling steps are skipped. In the code, `classification` holds Claude's answer.

```typescript
if (classification.category === "spam") {
  await context.archiveEmail(email.messageId);
  await context.addLabel(email.messageId, "spam");
  return; // Don't notify for spam
}
```